**After migrating, my UI prints a whole object where it used to show "custom". Bug on Anthropic's side?**

It isn't a bug; the shape changed. With the `skills-2025-10-02` header, the Claude Skills API returns `source` as a plain string, either `"custom"` or `"anthropic"`. Without the header, `source` is an object:

```json
{"type": "custom"}
```

Read `source.type` rather than displaying or comparing `source` directly. The example catalog value is `"anthropic_example"`.

Check your version views too. Beta version objects included a `directory` field, and current ones don't. That field always equaled the Skill's `name`, so use the name wherever you showed `directory`.